**Shared container or one pod per conversation in Claude Agent SDK hosting**

When many conversations run inside one container, they share a blast radius, the boundary that limits what a problem can reach. The Claude Cookbook's Python hosting notebook accepts that arrangement for its Docker server (tier 1b) and its Modal deployment (tier 2). If every session has to be isolated separately, the notebook's answer is Kubernetes (tier 3), which routes each session to its own pod. The shared arrangement appears in the Claude Agent SDK hosting guide as pattern 4, single containers.